**Planning for a task that needs 50,000 tokens of thinking**

A problem that makes Claude think for 50,000 tokens is well beyond the point, roughly 32,000 thinking tokens, where a Claude API request risks running into a timeout or a connection limit. Thinking lengthens response time in general, and requests of this size are where the delay can cause failures. Such work should go through batch processing.